**Q: How do I stop Claude Desktop on 3P from sending crash reports to Anthropic? Does that switch anything else off?**

Set `disableEssentialTelemetry` to `true` in the managed configuration. In the app the setting is named "Block essential telemetry". It is a boolean that defaults to `false` and exists since version 1.2581.0 of Claude Desktop on 3P (third-party deployments).

The key blocks crash, error and performance reports to Anthropic. Its reach is wider than those reports, because it also stops the app's product-usage analytics and Claude Code's error reports. While the setting is on, the app only logs crashes.